**`Options.abortController` and custom-spawned processes**

`Options.abortController` starts a two-step shutdown in the TypeScript Agent SDK when it aborts. First the SDK closes the process's stdin so that the Claude Code CLI can shut down cleanly. Then it aborts `SpawnOptions.signal`, the signal passed to a custom `spawnClaudeCodeProcess` function, up to about two seconds later, or up to seven seconds later on Windows. A spawn function that must respond at the moment of the abort listens on `Options.abortController.signal`, taken from its enclosing scope.

```typescript
const abortController = new AbortController();

function start({ command, args, cwd, env, signal }: SpawnOptions) {
  abortController.signal.addEventListener("abort", () => console.log("aborted"));
  return spawn(command, args, { cwd, env, signal });
}
```